# Two routes from an upload to an agent in self-hosted Claude Managed Agents

An uploaded file can reach an agent in two ways on a self-hosted Claude Managed Agents server. Both use the Files API, which is in preview on self-hosted servers, and they serve different purposes.

The first route goes through messages. A client uploads an image or a document once and receives an ID. Whenever a message refers to that file in an `image` or `document` block, the server includes the file in the session's model requests. This route fits material that the agent should read, such as a screenshot of a broken page or a product manual. Because the ID can be used in any message, the manual can appear in many messages and sessions with no second upload.

The second route goes through the sandbox and depends on the server copying files in and out. A file attached as a session resource appears under `/mnt/session/uploads`, where it is read-only. Whatever the agent writes under `/mnt/session/outputs` can be downloaded by clients, and the server itself informs the agent of that directory. This route fits jobs in which the agent works on files and returns results.

The two directories explain an asymmetry in what clients can do:

| Client action | Possible |
|---|---|
| Upload a file | Yes |
| List files or read their metadata | Yes |
| Delete a file | Yes |
| Download an uploaded file | No |
| Download a file written under `/mnt/session/outputs` | Yes |

An application that must show users their original upload again therefore keeps its own copy.